**Q: I write reports in APA style. A colleague told me the Tavily plugin for Claude Code can produce research with APA citations. Is that right?**

Your colleague is right. The Tavily plugin for Claude Code runs AI-powered research that pulls multiple sources together and synthesizes them into a cited report, and the citation format is configurable. Four formats are offered: numbered, MLA, APA and Chicago. APA therefore covers your usual reports, and the other three are there if a different piece of writing calls for them. You can start this kind of research with the `/tavily-research` skill or ask in plain language, as in the example prompt from the plugin's listing, "research the competitive landscape for AI code editors and cite your sources".